# Design note: identity and network requirements for Claude Code with Chrome

**Audience:** people who support teams that use Claude Code with the Claude in Chrome extension on a Pro, Max, Ultra, Team or Enterprise plan.

Beyond having Chrome open with the extension running, the connection depends on two things.

## Matching identity

The extension and Claude Code must be signed in to the same claude.ai account and the same organization. The organization half matters for users who belong to more than one. With identical accounts but different organizations, Claude's browser tools still return "Browser extension is not connected". Claude Code reports its side of the match in the `Organization` row of `/status`, run at the Claude Code prompt.

## Reachable bridge host

The connection involves `bridge.claudeusercontent.com`. A network that blocks Claude Code from that host, or an organization IP allowlist that rejects the connection to it, produces errors that resemble sign-in problems.

## Order of checks

Both related errors are diagnosed with identity first and network last.

*"Browser extension is not connected"*
1. Check that account and organization match.
2. Restart Chrome and Claude Code.
3. Run `/chrome` to reconnect.
4. If the error persists and the organization uses IP allowlisting, examine whether the allowlist rejects `bridge.claudeusercontent.com`.

*"No browsers are connected"*
1. Confirm that Chrome is open.
2. Confirm that the extension's account and organization match those of Claude Code.
3. If both are true, check that the network lets Claude Code reach `bridge.claudeusercontent.com`.